**Directing a Claude Platform on AWS request to a workspace**

When an application runs inference or works with resources through Claude Platform on AWS, the call is aimed at one workspace, so the application has to identify it. The identifier looks like `wrkspc_01AbCdEf23GhIj`, with an alphanumeric string after a `wrkspc_` tag. A developer sends that string as a request header on these calls, and the header's name is `anthropic-workspace-id`.